# Design Note: Bookkeeping for MCP Progress Tokens

In the Model Context Protocol (MCP), specification version 2026-07-28, a client asks for status updates on a request by attaching a `progressToken`, and the server answers, if it chooses to, with `notifications/progress` messages that repeat the token. Both sides carry some bookkeeping, and the specification says clients and servers SHOULD each track the progress tokens that are active.

**On the client.** The client creates the tokens, using any method it likes, provided each is a string or an integer. The uniqueness rule is scoped to active requests: a token MUST NOT collide with one used by another request still in flight. Knowing which tokens are active is how a client can verify that before it sends a new request.

**On the server.** A notification MUST reference only a token that passes two tests. The token was provided in an active request, and it is associated with an operation still in progress. A token the server made up fails the first test, and a token whose operation has finished fails the second. Checking a record of active tokens before each send helps the server honor both.

**Controlling volume.** A server is free to choose how often it reports, which means a busy operation could produce a large stream of messages. Both parties SHOULD implement rate limiting to prevent flooding. The recommendation covers the client that receives the notifications as well as the server that sends them.